**Claude said "the export has started" and my program exited**

*New here. With async tools on `claude-opus-5-6`, Claude told me the job was underway, called no tool, and my script ended. Is that a model bug?*

That response is normal. With async tools on the Messages API, `claude-opus-5-6` and the other supported models can end a turn while a call is still running. The problem is the loop's exit condition. Both of the common ones stop too early: testing for `end_turn`, and this one:

```python
while stop_reason == "tool_use":
```

Before exiting, check whether any call is still running, meaning it got a `status: "running"` result and has no final result yet. If one is, wait for the work and send its result in a new `user` message. The API doesn't report running calls, so your application keeps that list.